To make self-hosted Claude Managed Agents on Kubernetes trust the private certificate authority behind a Model Context Protocol (MCP) host, deliver the authority's certificate, saved as `ca.pem`, through a ConfigMap. With no such ConfigMap configured yet, this command creates one:

```bash
kubectl -n cma-server create configmap cma-trusted-ca --from-file=ca.pem
```

The name `cma-trusted-ca` also has to be set in the server values file as `server.trustedCA.configMapName`. Where that key already has a value, put the certificate into the `ca.pem` of the ConfigMap it names instead.